Mei is putting a small JSON file on her company's website so that unfamiliar MCP servers can learn who her note-taking client is. She has written only the app's name and wonders what else must go in.

This file is an OAuth Client ID Metadata Document, defined for the Model Context Protocol in SEP-991 (created 2025-07-07, Final, a historical record that does not reflect later protocol changes). It MUST be valid JSON with at least four fields. `client_id` matches the document's own URL exactly. `client_name` is the human-readable name for authorization prompts. `redirect_uris` is an array of allowed redirect URIs. `token_endpoint_auth_method` is "none" for public clients.

```json
{
  "client_id": "https://app.example.com/oauth/client-metadata.json",
  "client_name": "Example MCP Client",
  "redirect_uris": ["http://localhost:3000/callback"],
  "token_endpoint_auth_method": "none"
}
```

If Mei later moves the file to another URL, `client_id` has to change to match it.